**What's the exact sequence to fix a missing `CMA_PG_USER` when upgrading self-hosted Claude Managed Agents on Docker Compose?**

Use a terminal set up as for preparing the new release. From the old Compose directory, start the old stack, because `keep-names.sh` reads the old containers. Then record the database and volume names:

```bash
docker compose up -d
sh "<new-directory>/keep-names.sh" && cp .env "<new-directory>/"
```

`<new-directory>` is the new Compose directory's full path, and the copy overwrites its `.env`. If the script failed or didn't run the first time, also run `cp compose.config.yaml "<new-directory>/"`.

Redo your edits for the new release in each overwritten file. Finally, from the old directory, continue with starting the new release, which stops the old stack first.